A volunteer treasurer for a small-town pipe band has only ever applied to the local council for money. This year the committee asks him who else in New Zealand gives grants to groups like theirs, and he cannot name the other kinds of organisation.

Community Funding NZ, the plugin by All Too Human in the Claude marketplace, has a database that spans five kinds of New Zealand community grant funder: councils, community trusts, gaming trusts, foundations and government programmes. Together they number more than 380 funders. The council the treasurer already knows is therefore one category among five. With the plugin added to Claude, he can ask in plain English for funders for the band's project, and his AI has direct access to a database that holds all five kinds.